# Troubleshooting: signed in to Claude for Government but unable to send messages

**Symptom.** Signing in works and the Claude for Government portal loads, yet no message can be sent to Claude.

**Check.** Open the **Account** tab and look at **Seat tier**, the field that governs how much Claude usage you get and which Claude models you are allowed to use. If it reads "No seat assigned", the missing seat is the cause. The **Usage** tab confirms it: where your allowance would normally appear, it shows "No seat tier assigned". The two tabs word the condition differently, but they describe the same state.

**Cause.** An account without a seat tier can sign in and see the portal, and it cannot send any messages to Claude.

**Fix for most people.** Ask your organization's owner to assign you a seat.

**Fix if you are an organization owner.** Owners can land in this state too. Ownership does not include a seat, because Claude for Government grants administrative access and Claude usage separately. When an owner with no seat views their own profile, the page links straight to **Admin → Users**. Follow that link and assign yourself a seat there.

**Related point for owners.** Assignment by an owner is one of two ways a seat reaches a person. Seats can also be assigned automatically.

**A similar but different problem.** If a seat tier is shown but it is the wrong one, the contact is still your organization's owner.